**Q: Quick check: fetching and deleting one external key config in the Claude API use the same URL, just different verbs?**

That's correct. Both act on the path that carries the config's ID, as listed in the Claude API's beta reference:

```
GET /v1/organizations/external_keys/{external_key_id}
DELETE /v1/organizations/external_keys/{external_key_id}
```

With `GET`, you reach Get External Key, which retrieves a single external key config in the caller's organization by its ID. With `DELETE`, you reach Delete External Key, which deletes the config. A third verb works on this path too: `POST` performs a partial update of the external key config.